Plaintext files are never an acceptable place for a local MCP server's secrets, according to `local-security.md` in Anthropic's `build-mcpb` skill. A server that needs more than the host's keychain integration offers can use `keyring` in Python or `keytar` in Node itself. For config secrets, the host does the work: it keeps the value in the OS keychain and hands it over as an env var, which the server must keep out of logs and tool results. The manifest requests this handling with `sensitive: true` in `user_config`.